**Could someone paste a working curl command for an Access Transparency inclusion proof? I'd like to try it by hand before writing code.**

This command asks Anthropic's Compliance API for the proof that the event at position 41 is in your organization's transparency log, a beta feature of Access Transparency:

```bash
curl --fail-with-body -sS -G \
  "https://api.anthropic.com/v1/compliance/transparency_log/inclusion" \
  --data-urlencode "leaf_index=41" \
  -H "x-api-key: $ANTHROPIC_COMPLIANCE_ACCESS_KEY" \
  -H "anthropic-version: 2026-10-21"
```

Replace `41` with the `transparency_log_leaf_index` that the Activity Feed served on your event. The `x-api-key` header takes the same Compliance API key, with the same scope, that you use for the Activity Feed. If no Access Transparency event has been recorded for your organization since enablement, the log does not exist yet and the call returns `404`.